Keeping a tool out of Claude's initial context does not mean leaving it out of the request. A Claude API call still sends each full definition in `tools`, and those that should wait until Claude discovers them carry `defer_loading: true`. Adding an entry of type `tool_search_tool_regex_20251119` or `tool_search_tool_bm25_20251119` to the same array completes the setup for the tool search tool on Claude 4.5 and later models. In the Python SDK, such a `tools` value looks like this:

```python
tools = [
    {"type": "tool_search_tool_bm25_20251119", "name": "tool_search_tool_bm25"},
    {
        "name": "search_files",
        "description": "Search through files in the workspace",
        "input_schema": {
            "type": "object",
            "properties": {"query": {"type": "string"}},
            "required": ["query"],
        },
        "defer_loading": True,
    },
]
```